# `custom_id` in the Claude Message Batches API

`custom_id` is a developer-provided string that identifies each request in a Message Batch created with `POST /v1/messages/batches`. It must be unique within the batch and between 1 and 64 characters long. Only letters, digits, underscores and hyphens are allowed, as the pattern below specifies. The ID helps match results to requests, since results may be given out of request order.

```
^[a-zA-Z0-9_-]{1,64}$
```